Does file handling on Claude Platform require a beta header in Rust? It does not. With the Anthropic Rust SDK, a developer can send a PDF up, fetch a file that Claude created, or remove a file without adding a beta header to the request. These operations make up the Files API, and Rust code reaches all of them through `client.files()`, as this download shows:

```rust
client.files().download(file_id).await?.save_to(path).await?;
```

That line overwrites anything already at `path`, so the program should pick the path itself.